**Q: If I forget the region or workspace ID with a Claude Platform on AWS SDK client, what HTTP error comes back?**

None, because no request is sent. A missing region or `workspace_id` makes the SDK client throw while it is being constructed. In Python the failure is on this line:

```python
from anthropic import AnthropicAWS

client = AnthropicAWS()  # throws if region or workspace_id is missing
```

Fix it by setting `AWS_REGION` and `ANTHROPIC_AWS_WORKSPACE_ID`, or by passing both values as constructor arguments. A 403, by contrast, shows that a request did reach the server.

The `ant` CLI behaves differently. It has no client to construct, and a missing workspace ID doesn't throw there, so confirm your setup with `ant auth status`.